The entry cell is the first probe of the model × effort cost walk: the highest cost-plausible new-generation Claude tier, run at low effort against an eval's quality floor. In one bounded probe it reveals the workload's regime, ordinary or frontier-hard, and the regime decides whether upgrading the model is a cost lever or a quality lever. Across two measured migrations, the entry cell passed at low effort on the ordinary-workload eval and failed the floor on the frontier-hard eval.